A project manager building a study timeline hopes to sign up the first volunteer next month and to adjust the visit schedule afterward. He checks what the draft commits the team to. It was written with the clinical-trial-protocol skill, a Claude Code skill in Anthropic's anthropics/healthcare repository, which offers two templates for the Statement of Compliance.

On his question the two templates agree. The protocol, informed consent form(s), recruitment materials and all participant materials will be submitted to the Institutional Review Board (IRB) for review and approval. "Approval of both the protocol and the consent form must be obtained before any participant is enrolled." Any amendment to the protocol will require IRB review and approval before the changes are implemented. His timeline therefore places both approvals ahead of first enrollment, and places IRB approval ahead of any amended visit schedule, whichever template the draft uses.